In Anthropic's Small Business plugin, the outreach-composer skill sets a firm rule for contacts who have a phone number but no email address: "Never draft an email for a contact with no email address, and never guess one to make the batch look complete." Two reasons are given. An email written for such a contact is a message that can never be sent, and inventing or pattern-guessing an address for them is how a sending domain gets flagged.